A veterinary clinic's discharge-note generator grew its error handling one crash at a time, and the developer now wants one tidy block that covers every outcome. The Anthropic Python SDK for the Claude API raises a named exception class for each kind of failure, so a full handler around `client.messages.create(...)` has seven `except` clauses. They run from the specific request, key, model and rate-limit errors to the general status error, and end with the network error:

```python
import anthropic

try:
    response = client.messages.create(...)
except anthropic.BadRequestError as e:
    print(f"Bad request: {e.message}")
except anthropic.AuthenticationError:
    print("Invalid API key")
except anthropic.PermissionDeniedError:
    print("API key lacks required permissions")
except anthropic.NotFoundError:
    print("Invalid model or endpoint")
except anthropic.RateLimitError as e:
    print("Rate limited")
except anthropic.APIStatusError as e:
    print(f"API error {e.status_code}: {e.message}")
except anthropic.APIConnectionError:
    print("Network error")
```

Each branch gives the clinic's front-desk staff a message that names the actual problem.